**The Claude Agent SDK's interactive file checkpointing example**

The interactive checkpointing example is a short Python or TypeScript program that demonstrates rewinding an agent's file edits. You first create a small utility file, `utils.py` or `utils.ts`, with `add`, `subtract`, `multiply` and `divide` functions. The script has the agent add doc comments to that file and then prompts `Rewind to remove the doc comments? (y/n): `. Answering `y` puts the file back in its original state, and any other answer keeps the modified version. Install the Claude Agent SDK before you begin.